A quality director is handed a polished customer copy of a corrective-action report and asked to sign it. It reads well, but he cannot tell what the original said.

The root-cause-capa skill in Anthropic's Claude for Manufacturing plugin avoids putting him in that position. In its redaction pass, the quality owner approves the diff, meaning the side-by-side list of changes between the internal 8D problem-solving report and the customer version, and not the redacted document. The skill gives a specific reason: reading a clean customer version tells the reviewer nothing about what was taken out. The risk also runs in both directions. Something sensitive may have been left in, or something the customer needed may have been removed.

With the diff, the director sees each location, the internal wording, the customer wording and the reason for the change before he approves.